Nadia is a technical writer who built a counter panel for Claude Code. It works all afternoon, but the number lives only in a JavaScript variable, and she has started copying it into a text file before quitting so she can carry it over.

Her Claude Code mod can use `$.store`, a key-value store that persists between sessions on her machine. She saves the value whenever it changes and reads it back at startup, for instance in the `session.start` hook:

```javascript
// in the button's onPress callback
await $.store.set('count', count)

// in the session.start hook
const saved = await $.store.get('count')
if (typeof saved === 'number') count = saved
```

The type check leaves `count` at its starting value when no earlier session saved a number. With both calls in place, Nadia can exit, restart Claude Code, reopen her pane, and find the count where she left it.